**`not_connected` and `disconnected` connection statuses**

`not_connected` and `disconnected` are connection statuses that explain a 403 `user_profile_billing_not_authorized` in linked billing (Claude Platform OAuth, beta). `not_connected` means that the customer hasn't linked through this app, and a link through another of your apps, such as a separate test app, doesn't count. `disconnected` means that the connection has ended: `last_revoked_reason.type` says why, and the profile shows as **Unlinked** on your User profiles page. With either status, a request can bill only you, using `bill_to: "self"`, until the customer links through this app.